**Rebuilding the model after the thesis changes**

When the thesis behind a pitch changes and the model has to be rebuilt, the work is handed to `model-builder`. The handoff has two steps: the orchestrating agent emits a `handoff_request` naming `model-builder`, and either the deployer's workflow engine or `scripts/orchestrate.py` routes it as a new steering event, an instruction sent to an agent. Deployers wanting the allowlist and payload-validation pattern can read it in that script. This flow belongs to the Pitch Agent managed-agent template in Anthropic's anthropics/financial-services repository.